Three levels of output are available when Python code streams an automated Claude tool loop. Individual events come from the innermost loop. One level out, each turn's accumulated message comes from `get_final_message()`. After both loops, the script prints `runner.until_done()`. The whole structure depends on passing `stream=True` to the beta `client.beta.messages.tool_runner` in the Python SDK; `calculate_sum` below stands for a tool you have already defined.

```python
runner = client.beta.messages.tool_runner(
    model="claude-opus-5-6",
    max_tokens=1024,
    tools=[calculate_sum],
    messages=[{"role": "user", "content": "What is 8 + 34?"}],
    stream=True,
)

for message_stream in runner:
    for event in message_stream:
        print(event)
    print(message_stream.get_final_message())

print(runner.until_done())
```